At a logistics company, an administrator named Ravi connects Claude Code through Amazon Bedrock and identifies the model by an ARN. A developer reports that her helper marked `model: opus` simply runs on the same model as her conversation.

The cause can be an unknown model family. When Claude Code can't tell which family the parent model belongs to, as with a Bedrock ARN it can't look up, a subagent using the `opus` alias runs on its parent conversation's model. The alias may be in the subagent's `model` field or in the per-invocation parameter.

This case is narrow: it concerns only the `opus` alias, and only on a provider other than the Anthropic API. To choose which Opus version the subagent gets, Ravi sets `ANTHROPIC_DEFAULT_OPUS_MODEL`.